**How does a SubagentStart hook in Claude Code tell which subagent is starting?**

Two event-specific fields arrive alongside the common input fields. `agent_id` is the unique identifier of that particular subagent, and `agent_type` is the agent name, the same value the hook's matcher filters on.

```json
{
  "session_id": "abc123",
  "cwd": "/Users/...",
  "hook_event_name": "SubagentStart",
  "agent_id": "agent-abc123",
  "agent_type": "Explore"
}
```

Read `agent_type` when you care about the kind of agent, for instance to treat `Explore` differently from `Plan`. Read `agent_id` when you need to track one specific subagent.